**Choosing the mode a Claude Code session starts in**

Someone who opened Claude Code in an interactive terminal or in VS Code after updating to 2.1.284, released September 28, 2026, and who had never configured a permission mode, found the session starting in auto mode. Plan and provider made no difference to this new default. For a user who wanted sessions to begin in another permission mode, the release kept an override in place: the `permissions.defaultMode` setting.